**New hires can't start sessions that work for everyone else**

Gabriel supports developers at a logistics company. Two people who joined this week report that their Claude Code cloud sessions with a repository never start on the company's self-hosted runners, while longtime staff have no trouble with the same repository.

The runners use the Anthropic git proxy (`--use-anthropic-git-proxy`), so Anthropic serves git for the sessions. For a user session, Anthropic uses the GitHub OAuth token stored for the person who created it. Each person who creates user sessions with a repository therefore has to connect their own GitHub account, and without that connection those sessions don't start.

Gabriel asks both newcomers to connect GitHub and adds the step to the onboarding checklist. Self-hosted environments are in public beta on Team and Enterprise plans.